A local historian has boxes of transcribed letters and wants to discuss them with Claude. Before he starts, he asks a practical question: is there a ceiling on how much text Claude can keep in view?

There is. A language model's context, the material it works from in the current conversation, has a maximum size known as the context window, and it is counted in tokens. When Claude Academy's tutorial on context was written, the flagship Claude models could hold up to a million tokens. For a sense of scale, that is roughly three copies of Moby-Dick.

The historian can use that comparison to size up his collection, remembering that the figure described the flagship models at that time. He should also leave room, because his letters are not the only thing that fills the window.